Anthropic may add a hostname for Claude Enterprise MCP tunnels, and it gives notice first. Networks that filter by hostname allow the names their deployment uses. A team that wants to avoid editing firewall rules when a tunnel client hostname is added can replace its entries for `elm.relay.anthropic.com` and `maple.relay.anthropic.com` with one wildcard, `*.relay.anthropic.com`.